Amara produces a weekly podcast and has a fixed routine for turning a transcript into show notes: timestamps first, then guest links, then a two-line teaser. She has written the routine down in a folder on her laptop and wants Claude to learn it.

A custom skill does this. It is a skill you create yourself to teach Claude a specific workflow, and like all skills it requires code execution to be enabled. Once her folder follows the skill structure, Amara adds it in these steps:

1. Package the skill folder as a ZIP file.
2. Go to Customize > Skills.
3. Click the "+" button, then "+ Create skill."
4. Select "Upload a skill."
5. Upload the ZIP file containing the skill folder.

The skill appears in her skills list, where she can toggle it on or off.